A plant nursery's ordering assistant has Claude calculate weekly seedling quantities, and the prompt ends with "then post the result to our supplier's web address." The numbers come out fine, but the supplier never receives anything.

No network call can leave the code execution tool's sandbox. Internet access is completely disabled for security, and outbound requests aren't allowed. The container is also fully isolated from the host system and from other containers, and its file access is limited to the workspace directory.

Delivery therefore belongs in the nursery's own backend. Prompt Claude to copy the finished file into `$OUTPUT_DIR`, the directory whose top-level files are returned from a Bash call:

```bash
cp /tmp/order.csv "$OUTPUT_DIR/" && ls "$OUTPUT_DIR"
```

The result's `content` list then holds a `file_id`. The backend retrieves the file with the Files API and sends it to the supplier itself.